**The one account on the EFS allow list that isn't Anthropic's**

One account that uses the key of an Enterprise Frontier Safeguards (EFS) bucket on Google Cloud comes from your own project. It still has to be allowed, next to Anthropic's accounts, whenever domain-restricted sharing (IAM grants limited to organization members) is on. Build its address from `service-`, your project's number and `@gs-project-accounts.iam.gserviceaccount.com`. Project number `123456789012`, for example, gives `service-123456789012@gs-project-accounts.iam.gserviceaccount.com`. This account is the project's Cloud Storage service agent. EFS is a beta feature of Claude Platform.